**Our team stayed on Claude Opus 4.6 because we figured the newer Opus would be pricier. What would we actually gain or give up with Claude Opus 5.6?**

Claude Opus 5.6 has the lower per-token price. It costs $4 per million input tokens and $20 per million output tokens, against $5 and $25 for Claude Opus 4.6. Its reliable knowledge cutoff, the date through which a model's knowledge is most extensive and reliable, is October 2026 instead of May 2025. Both models have a 1M-token context window and a 128K max output on the synchronous Messages API.

Two things deserve attention when migrating. Adaptive thinking, where the model decides how much to think, is always on in Claude Opus 5.6. Also, 1M tokens holds roughly 555k words on the current tokenizer, versus about 750k on Claude Opus 4.6.